**Q: Our SEP lives in our Working Group's fork and has no number yet. Can we queue it for formal review from there?**

Not from the fork alone. Under SEP-3398, the Model Context Protocol (MCP) release cycle proposal accepted on 2026-10-14, a canonical SEP pull request in the main MCP repository must exist before queue submission for formal review, whether a Working Group (WG) or the Core Maintainer group is the sponsor. Use a placeholder number until that PR supplies the SEP number, following SEP-1850.

Your WG-sponsored PR links to the WG review and approval. Proposals sponsored by the Core Maintainer group may start directly in the main repository. On either path, record the sponsoring group's decision and the consultation with affected WGs in the PR.